An IT administrator at a university lab, Hannah, knows that about 150 people belong to her Workspace, yet her roster script prints only 20 names. She suspects that members have gone missing.

Nobody is missing; she is seeing the default page size. The Claude API's List Workspace Members endpoint, one of the beta organization endpoints, returns `20` items per page unless the optional `limit` query parameter says otherwise. `limit` is a number, and it accepts values from `1` to `1000`. A value of 200 brings Hannah's whole roster back in one response:

```bash
curl "https://api.anthropic.com/v1/organizations/workspaces/$WORKSPACE_ID/members?limit=200" \
    -H 'anthropic-version: 2026-10-21' \
    -H "Authorization: Bearer $ANTHROPIC_API_KEY"
```

A Workspace with more than 1000 members cannot fit on one page, so it takes further requests; the response's `has_more` field shows whether more results remain.